**Porting our Claude Managed Agents thread monitor from Python to Java, with a PHP dashboard alongside. Can I just camelCase every field name for both?**

Mostly, but the ID suffix differs between those two languages. The session thread fields in Claude Managed Agents (beta) are spelled per SDK:

| API name | Java | PHP | C# and Go |
| --- | --- | --- | --- |
| `session_thread_id` | `sessionThreadId` | `sessionThreadID` | `SessionThreadID` |
| `agent_name` | `agentName` | `agentName` | `AgentName` |
| `stop_reason` | `stopReason` | `stopReason` | `StopReason` |

Java ends the thread ID with `Id`, while PHP ends it with `ID`. C# and Go use `ID` too, with a capital first letter. You'll meet `session_thread_id` and `agent_name` on `session.thread_created`, the event announcing a new thread, and `stop_reason` on `session.thread_status_idle`, where it explains why the agent stopped.